**Q: My team's days are mostly a long stream of ordinary stuff: a pile of bug tickets, weekly reports, endless forms. Which of Anthropic's two 5.6 models is meant for that kind of thing?**

That description matches Claude Sonnet 5.6. Anthropic says that Sonnet 5.6 is built for everyday coding and professional work, and for high-volume tasks in particular. The examples it gives are fixing bugs, drafting reports, and filling in forms, which are the three jobs you listed. The other model in the announcement, Claude Opus 5.6, is described differently: Anthropic says it can work for hours with little steering on complex jobs, such as tracing an outage to its root cause.